**Worked example: idle check-ins for a Claude Code `/goal` over one morning**

A developer opens an interactive session on Claude Code v2.1.246 or later, sets a completion condition with `/goal`, and walks away. Claude starts a long build as a background shell command, and from 9:00 the goal is waiting on it. All settings are defaults, and the build keeps running without finishing.

| Time | Wait before it | Event |
| :- | :- | :- |
| 9:30 | 30 minutes | First check-in comes due |
| 10:30 | 1 hour | Second check-in comes due |
| 12:30 | 2 hours | Third check-in comes due |

A check-in is a message in which Claude Code names the tasks still running and asks Claude to read what they have output, wait if they are advancing, and repair or stop the stuck ones. Check-ins of any kind need v2.1.234 or later.

The gaps double after the first check-in and stop growing at four times the first interval, which is why 2 hours is the longest wait with the 30-minute default.

Nobody typed anything during the morning. Because the session is interactive, Claude Code starts a turn by itself to deliver each check-in, a behavior that requires v2.1.236 or later. Had the build stopped without reporting a result, Claude Code would have asked Claude to continue toward the goal.

The 12:30 check-in is the last idle one for now. Between two prompts from the user, Claude Code starts no more than three idle check-ins per goal, and the third announces that idle check-ins are paused until another prompt arrives. Releases before v2.1.246 had no such cap.